**`client.beta.messages.toolRunner`: the option pair for threshold compaction**

`client.beta.messages.toolRunner` creates a tool runner in the Claude TypeScript SDK. For server-side compaction, a beta feature in which the API summarizes the conversation at a token threshold, it takes two options together. `betas` names the beta, and `context_management` lists a compaction edit with its trigger. The trigger `value` cannot be below 50,000 tokens.

```typescript
const runner = client.beta.messages.toolRunner({
  // ...
  betas: ["compact-2026-01-12"],
  context_management: {
    edits: [{ type: "compact_20260112", trigger: { type: "input_tokens", value: 100_000 } }]
  }
});
```